While assembling exhibits for a company sale, a general counsel spots an agreement on the list of major contracts that gives a lender a claim over the target's equipment. A colleague prepared the list of encumbrances, and she is not sure the two match.

This kind of mismatch is one of the things that the material-contract-schedule skill, part of the corporate-legal plugin in anthropics/claude-for-legal, checks before the material contracts schedule is delivered. Its cross-check requires the schedule to be consistent with the other reps, meaning the other representations in the purchase agreement. The example it gives is that a contract on Schedule 3.X that creates a lien should also be on the liens schedule. For the general counsel, the step is to take that agreement from Schedule 3.X and confirm that it appears on the liens schedule too.